**A cache hit now, a miss 8 minutes on**

A developer expecting a long wait might resend the current prompt with the longer cache duration, see a successful read, and assume the entries now last an hour. They do not. In Anthropic's October 2026 Messages API trials on Claude Opus 5.5, Claude Fable 5.1, Claude Haiku 5.5 and Claude Sonnet 5.5, the same request found nothing cached after 8 minutes. A 1-hour request that adds nothing leaves 5-minute prompt cache entries unextended.